**Tools and skills: two things Anthropic's container sets up for you**

Equipping a sandbox takes built-in tools and a local copy of the agent's skills. With Claude Managed Agents (beta) on a `cloud` environment, the skills download is automatic and `agent_toolset_20260401` delivers the tools. Hosting the sandbox yourself (`self_hosted`) moves both to the worker. Tools can be the `ant` CLI fixed set, `beta_agent_toolset(env)` or the `EnvironmentWorker` default. Skills land in `{workdir}/skills/` provided `client` and `session_id` are available to the helper doing the fetch, which is `EnvironmentWorker` or `AgentToolContext`.